**How can my code tell that a user profile delete on the Claude API really worked, especially if the first attempt fails on the server side?**

On success, `DELETE /v1/user_profiles/{id}` responds with the same `uprof_` ID and `"type": "user_profile_deleted"`. The Anthropic Python SDK exposes the ID on the returned object:

```python
client = anthropic.Anthropic()

deleted = client.user_profiles.delete(profile_id)

print(deleted.id)
```

A server error leaves the outcome unknown, so send the delete again. If that retry comes back as a `404`, the first delete went through and the user profile is gone. Your handler should therefore count a `404` on the retry after a server error as a completed delete, not as a failure to escalate.